**Customer FAQ: questions from the middle of a Linked billing approval**

A developer's help center can adapt these answers. They describe the approval page on `auth.claude.com` for Linked billing, the beta Claude Platform OAuth feature that connects a customer's Claude organization to an app for billing. The flow can change during the beta.

**How do I know which app I'm approving?**
The app's name appears on each screen of the approval page.

**Can I stop partway through?**
Yes. A **Cancel** button is on every screen, and using it means that no connection is made.

**Who pays for the usage, and at what price?**
Your organization pays, at its own rates. The **How it works** screen states this, and you click **Continue** to move past it.

**Why does the list show organizations that I can't link?**
If you belong to several Claude Platform organizations, the **Select an organization** screen can appear even when only one of them is able to link. In that case it lists the others as well.

**The page shows my personal account, but I need my work account.**
You can switch accounts on the approval page itself, which displays the account currently signed in.

**I was already signed in. Why am I asked again?**
The page can request a fresh sign-in from someone who is signed in.

**I clicked the final button and never saw a success message from Claude. Did something fail?**
The missing message is expected. On the last screen you review what the app can do, including its monthly spend cap, and click **Link and authorize**. Your browser then returns to the app with no confirmation screen.